**Q: Can I break Claude Code usage down by subscription and seat tier in my OTel backend?**

From Claude Code v2.1.317, yes, for sessions with the right sign-in. Two attributes are included on metrics and events when available.

`anthropic.plan` reports the plan as `pro`, `max`, `team` or `enterprise`. It appears only when the session uses a claude.ai sign-in.

`anthropic.seat_type` reports the seat as `premium`, `standard`, `usage_based` or `other`. Its condition is narrower: the session must use a claude.ai Team or Enterprise sign-in. A Pro or Max session can therefore carry `anthropic.plan` but not `anthropic.seat_type`, and a session that doesn't use a claude.ai sign-in carries neither.